# Changing directories mid-session in Claude Code without losing the prompt cache

A Claude Code session that began in one folder sometimes needs to continue in another. Since June 8, 2026, when version 2.1.169 shipped, the working directory of an ongoing session could be changed while the prompt cache stayed unbroken. The slash command introduced for this move is:

```
/cd
```